**When a batch result ends early and offers nothing to resume with**

Some results from the Claude Message Batches API stop short of a finished turn yet carry no token, even though the request's `params` included `"resumption": {"type": "enabled"}`. An early stop without a token is possible for a batch request. A refused request never gets one in a batch, so retrying it can't rely on a token. Both outcomes are part of the rules for Resumable Messages, the beta feature (`resumption-2026-10-08`) whose tokens continue paused turns.